Results may not appear the moment you enable risk detection on a self-hosted Claude Managed Agents server. The first review of agent sessions starts immediately, but a check can need several minutes to finish. You can tell that it is still going by looking at the **Risk detection** page in the console, which displays **Check running** for as long as the check lasts.